# Files-only runs and registry-route runs in Clinical Trial Forecast, compared

The Clinical Trial Forecast skill in the anthropics/life-sciences repository behaves differently depending on the data access the person chose at launch. The table sets a run on files only beside a run with an outside registry route, which is an allowed registry connector or the registry's API v2 through allowed web_fetch.

| Aspect | Files only | Outside registry route |
|---|---|---|
| Opening notes in a step's prompt | A note on the local source library, plus one saying only the project files are available | The note on the local source library |
| Meaning of "clinical_trials connector" | The run's records | The allowed connector, otherwise API v2 through web_fetch |
| Registry search step | Does not apply | Runs the queries in registry/queries.json |
| Trial records | The attached records | The connector's get-trial-details tool, or web_fetch of record_url from the batch file |

In a files-only run, the material is whatever was attached to the task or packed into data/: registry records under raw/ctgov/, and papers, protocols and regulatory documents under sources/docs/, indexed in sources/INDEX.tsv. Wherever a prompt says to search the web or query a connector, the sub-agent turns to these files and writes what is missing as a gap. A prompt's "pubmed connector" resolves to the attached documents, because neither a literature connector nor web tools for PubMed and journal pages are allowed.

With a registry route, each query has a ready-made api_url and params: condition or intervention, status, phase, study_type, and advanced_query in `AREA[...]` syntax. If record_url returns an error, the sub-agent fetches `https://clinicaltrials.gov/api/v2/studies/<NCT>?format=json` and says so in the step's problem field. Any files that such a run also has stay open to every step.